# Default Versus Comprehensive: The Two Modes of `/productivity:update`

The `update` skill belongs to the productivity plugin in Anthropic's anthropics/knowledge-work-plugins repository. It maintains `TASKS.md`, the plugin's markdown task list, and the plugin's workplace memory. Its two modes differ in how far they look.

| | `/productivity:update` | `/productivity:update --comprehensive` |
|---|---|---|
| Syncs tasks from external tools | Yes | Yes |
| Triages stale items | Yes | Yes |
| Checks memory for gaps | Yes | Yes |
| Deep scan of chat, email, calendar, docs | No | Yes |
| Flags missed todos from that activity | No | Yes |
| Suggests new memories from that activity | No | Yes |

Comprehensive mode is default mode plus three extra steps.

The first extra step gathers activity from whichever MCP sources are available. For chat, Claude is told to search recent messages and read active channels. For email, it searches sent messages. For documents, it lists recently touched docs, and for the calendar it lists recent and upcoming events.

In the second, that activity is compared against `TASKS.md` to surface action items that aren't tracked. The skill's examples include a chat message saying "I'll send the updated mockups by Friday", an email saying "I'll review the API spec this week", and a recurring "Phoenix Standup" meeting when no Phoenix tasks are active. The user picks which to add.

The third lists new people and new projects or topics that memory lacks, each with a mention frequency and context, and adds suggested cleanup. Suggestions are grouped by confidence. High-confidence items are offered for direct addition, while Claude asks about low-confidence ones.